**Where the encoded file goes**

Kofi writes internal tools for a bicycle manufacturer. He has an assembly manual in PDF form, already converted to a long base64 string in Python, and his instinct is to paste that string into the prompt text along with his question.

The Claude API has a dedicated place for it: a document content block, one item in the list of blocks that makes up a user message. The block's `"type"` is `"document"`. Its `"source"` object has three fields: `"type"` set to `"base64"`, `"media_type"` set to `"application/pdf"`, and `"data"` holding the encoded string.

```python
import base64

with open("manual.pdf", "rb") as f:
    file_bytes = base64.standard_b64encode(f.read()).decode("utf-8")

block = {
    "type": "document",
    "source": {
        "type": "base64",
        "media_type": "application/pdf",
        "data": file_bytes,
    },
}
```

Kofi's question goes into a separate text block in the same message.